**Design note: operating an MCP tunnel on our Kubernetes cluster**

*Footprint.* We deploy MCP tunnels on Claude Platform (research preview) with the Anthropic Helm chart. The tunnel stack lands as one Deployment, attached to a tunnel that is either created by the chart's setup hook or made earlier in the Claude Console.

*Configuration baseline.* Our `values.yaml` starts from the defaults of chart version 2.1.0, obtained by running `helm show values oci://us-docker.pkg.dev/anthropic-public-registry/charts/mcp-tunnel --version 2.1.0 > values.yaml`.

*Alternative considered.* Manual provisioning would have us create the tunnel in the Console, collect its ID, token and domain, produce a certificate authority (CA) and server certificate with `openssl` 1.1.1 or newer, register the CA in the Console, and load the credentials as Secrets. We chose programmatic access through a Workload Identity Federation rule instead.

*Credential lifecycle.* Two credentials change over time, by different mechanisms:

- The server certificate is renewed as needed by a daily CronJob. That job runs under a separate ServiceAccount, does its work locally without contacting the Tunnels API, and relies only on chart-granted Kubernetes RBAC. Our federation rule therefore omits it.
- The tunnel token rotates on our initiative. We increment `tunnel.tokenVersion`, for instance from `"1"` to `"2"`, and the rotation takes place on the following upgrade.

*Smoke test.* We keep a small Python server built with `from mcp.server import MCPServer` and `mcp = MCPServer("hello-server")`. It has one function decorated with `@mcp.tool()` and starts with `mcp.run(transport="streamable-http", host="0.0.0.0", port=9000, stateless_http=True)`. Its Service, `hello-mcp`, listens on port 9000, and its entry under `gateway.config.routes` is `echo: http://hello-mcp:9000`.